Extended thinking is one of the core features of the Claude API on Claude Platform. A developer configures it through request parameters, and one of those parameters is `budget_tokens`. That parameter carries requirements of its own, so a value cannot be picked without checking them first. Anthropic's extended thinking documentation describes the parameters, sets out the `budget_tokens` requirements and gives usage examples.